**Our Claude OAuth code exchange failed with `unauthorized_client`. I assume that burned the authorization code and the customer has to go through approval again?**

Not necessarily. In linked billing under the Claude Platform OAuth beta, an `unauthorized_client` refusal from the code exchange leaves the authorization code unused. The code lasts 5 minutes, so you can fix the app's setup in the Claude Console and exchange the very same code again.

Timing is the catch. A change you save in the Console can take a few minutes to reach `auth.claude.com`, the server that handles linking. If the exchange is refused a second time, wait and retry. Only when the code expires before an exchange succeeds do you need to send the customer to approve again.